**Why `model` or `speed` is `null` in the legacy usage report**

A `null` in place of a value like `"claude-opus-5-5"` means the request did not group by that dimension through `group_by[]`. When grouped, `model` holds such a name, `context_window` can read `"0-200k"`, `inference_geo` can read `"global"`, and `service_tier` and `speed` can each read `"standard"`. The same rule covers `account_id`, `api_key_id`, `service_account_id` and `workspace_id`, which are also `null` for usage without a user account, API key or service account, or from the default workspace. These nine dimensions appear on every result of the Claude API's Get Messages Usage Report. For new integrations, prefer `GET /v1/organizations/analytics/usage`.